The default for adaptive thinking on Claude Platform is that Claude thinks as much as the request and the model's default effort call for. Effort is the setting that governs how often and how deeply Claude thinks. Leave this default in place until your own tests reveal too much or too little thinking. If the right depth shifts partway through a cached conversation, use per-message effort.